A platform team at a retailer had placed cloud credentials in the `env` block of every machine's Claude Code managed settings. Tomás, who leads the move to the Enterprise Admin Console, looks for a field to hold those credentials and finds none.

The console can't set cloud credentials in `env`, so each developer needs their own. There are two exceptions: developers who sign in to an Amazon Bedrock proxy through the company's identity provider, and developers whom Claude Code signs in with in-app Google, Workforce Identity, or Entra ID sign-in.

If neither exception applies, Tomás can use the console's **Connection** page, which holds the provider or gateway settings, to name an AWS profile, a credentials file, or a helper script. Whatever it names must already be on each developer's computer.